# Configuration review: a gateway alias that should allow 1 MB skills

**Context.** An organization runs Claude Desktop on third-party (3P) with skill scanning on. Its gateway alias routes to Claude Opus 5.5, yet users can't save skills with more than 400 KB of text. The proposed change adds one key to the alias's entry in `inferenceModels`, the app's model list:

```
"anthropicFamilyTier": "opus"
```

**Review: changes requested.** `anthropicFamilyTier` has no effect on the size limits. The 1 MB limit needs an ID that providers use, such as `claude-opus-5-5` or `us.anthropic.claude-sonnet-5-5`. An alias isn't such an ID, and neither is an Amazon Bedrock application inference profile ARN. For these, the entry needs `behavesAs`:

```
"behavesAs": "claude-opus-5-5"
```

The value must match the model behind the ID: `claude-opus-5-6`, `claude-opus-5-5`, `claude-sonnet-5-6`, or `claude-sonnet-5-5`. Note the side effect: `behavesAs` also changes how sessions on that ID behave.

**If more aliases are added.** For a larger skill, Claude Desktop picks Claude Opus 5.6 first, then Claude Opus 5.5, Claude Sonnet 5.6, and Claude Sonnet 5.5. The two 5.6 models allow larger skills only from Claude Desktop 19.56994.0. On earlier versions, only Claude Opus 5.5 and Claude Sonnet 5.5 qualify.

**Verify after rollout.** On a device that has scanning on, open **Help > Troubleshooting > Generate Diagnostic Report** and click **Export to file**. In the saved `.zip` file, open `skills.txt` and read the line beginning `Scan size limits in force:`, which states both limits in bytes.